**Mixed Windows fleet: some PCs have Claude Desktop already, some don't. Same deployment for the offline package on all of them?**

No, split them into two groups when you distribute the offline installer for Claude Desktop on third-party (3P).

Windows devices without the app get the offline `.msix` package provisioned for all users.

Windows devices that already have the standard package need the procedure for replacing the standard package with the offline package. That procedure begins by listing the installed and provisioned packages in an elevated Windows PowerShell session, and what you do next depends on how many packages are installed and how their `Version` compares with your offline package. In both cases, you bring the installer across the network boundary with your usual software-distribution process.